When a request to enable a workload identity federation rule for a workspace fails with HTTP 403, the response body may carry a specific code at `error.details.error_code`. Besides the general HTTP errors common to every method of the Claude API, the Add Federation Rule Workspace endpoint, `POST /v1/organizations/federation_rules/{federation_rule_id}/workspaces`, has one such code for status 403: `sandbox_egress_restricted`.